**Path variables that work in both a skill's body and its Bash rules**

A Claude Code skill can mention a path in its markdown body and again in a Bash rule under `allowed-tools` in its frontmatter. Hard-coding isn't required in either spot, since Claude Code expands certain variables in both. These are `${CLAUDE_SKILL_DIR}` and `${CLAUDE_PROJECT_DIR}`, joined by `${CLAUDE_PLUGIN_ROOT}` and `${CLAUDE_PLUGIN_DATA}` when the skill is a plugin skill. For example, `"${CLAUDE_SKILL_DIR}/scripts/render.sh"` expands the same way in the body and inside a `Bash(...)` rule.